The tenant view of the Claude for Government web portal spans every organization in the agency's deployment, and tenant administrators reach it from the footer. Selecting the name of any organization there opens that organization's admin view. The tenant view has its own Readiness page, which lists what is blocking each organization and points to where the problem can be fixed.